With 24 language-specialist agents already created, a translation agency wants its lead assistant to list them all as named helpers and to use no others.

In Claude Managed Agents (beta), the lead agent's `multiagent_20261001` config covers this, within a limit. An enabled `subagents` member takes two optional settings, and an enabled `workflows` member takes the same two. `predefined_agents` is a list of up to 20 entries, so the agency has to cut its 24 down to 20 or fewer for that list. `inline_agents` is `{"type": "enabled"}` by default and can be set to `{"type": "disabled"}`.

```json
"subagents": {
  "type": "enabled",
  "predefined_agents": ["agent_abc123", "agent_def456"],
  "inline_agents": { "type": "disabled" }
}
```

One combination is rejected: `inline_agents` disabled together with an empty `predefined_agents` list returns a 400. The agency's script should confirm that the list has entries before sending the CreateAgent request.